**Examining code before changing it**

Refactoring or debugging through the Claude Messages API starts with Claude learning what is in the project. It may need a directory listing, a whole file, or a stretch of lines from a file. A single command of the text editor tool covers all three cases:

```json
{"command": "view", "path": "app.py"}
```

The target goes in `path`, which accepts a file or a directory, and an optional `view_range` limits a file read to certain lines. The `command` value for this operation must be `view`, sent to the tool named `str_replace_based_edit_tool`.